A freelance backend developer has been hired by a car rental company to support browser sharing between renters and support agents. He has an empty routes file and wants a reasonable way to divide the server's jobs.

The Zoom plugin in Anthropic's knowledge-work-plugins repository recommends four endpoints in its "Two Roles Pattern" guide for Zoom Cobrowse:

- `POST /api/customer/start` creates the session, the customer token and the PIN.
- `POST /api/agent/connect` validates the PIN and issues the agent token.
- `POST /api/session/revoke` ends the session.
- `GET /api/session/list` gives operational visibility.

This split fits the guide's other advice. Cobrowse has a customer role (`role_type=1`) and an agent role (`role_type=2`), each with a separate JWT generated on the server. The first endpoint serves the customer, the second serves the agent, and the last two handle ending and viewing sessions.